**Setting tone, format and background once for every session**

A user who wants Claude to know their preferred tone, output format, or role and team in every session can record that once as standing guidance. Claude Cowork calls this feature global instructions. The setting is found in the Claude desktop app under Settings > Claude Cowork, where an "Edit" control sits beside Global instructions; after clicking it, the user enters the text and saves it.